**Jump hosts in Claude Desktop on 3P**

Jump hosts, the intermediate machines that an SSH connection passes through on the way to its target, can be allowed by administrators for SSH remote sessions in Claude Desktop on third-party (3P). An SSH remote session runs the Claude Code engine on the target machine and keeps the interface on the user's device. These sessions require Claude Desktop 1.40609.0 or later, and they are off until an administrator allows hosts with `sshHostAllowlist`.